The Models endpoints of the Claude API are the exception to how a request carrying two credentials is handled in Linked billing (Claude Platform OAuth, beta). Some clients can put both an API key and a linked customer's OAuth access token on one request when `ANTHROPIC_API_KEY` is set. Elsewhere the API key wins over the token. On the Models endpoints, such a request can be refused.